Every integrity check fails in a Python job that stores lesson plans for a language-tutoring company, though the saved text looks complete. The plans are artifacts, versioned documents that Claude wrote in claude.ai chats, and the job hashes the full HTTP response from the artifact content endpoint.

That response is a JSON object with the text inside it. Get artifact metadata, in the Claude Compliance API for Claude Enterprise, calculates `size_bytes` and `md5` over the UTF-8 encoding of the version's text alone. The comparison target is therefore the `content` value, not the surrounding body:

```python
import hashlib
import json

def measure(response_body: bytes):
    text = json.loads(response_body)["content"].encode("utf-8")
    return len(text), hashlib.md5(text)
```

Measure bytes after encoding, because a count of characters differs from `size_bytes` when the text has accented letters. Use the same `version_id` for both requests.